Porting image code from the Claude API to Claude Models on Google Cloud (Google managed), Amazon Bedrock or Amazon Bedrock (bedrock-runtime) begins with a look at the `source` object in every image block. Web addresses and Files API IDs are not accepted on those platforms. Expect a lower request size limit too, plus a ceiling of 5 MB per base64-encoded image on either Bedrock platform. The replacement embeds the encoded picture and declares `"type": "base64"`.

```python
# Not available on these three platforms
url_source = {"type": "url", "url": "https://platform.claude.com/docs/images/vision-example.jpg"}
file_source = {"type": "file", "file_id": file_upload.id}  # file_upload: Files API upload result

# Available on these three platforms
base64_source = {"type": "base64", "media_type": "image/png", "data": image1_data}  # image1_data: base64 string
```